**Everything on my Mac comes from Homebrew and I'd like to keep it that way. What's the formula name for the Claude API CLI?**

On macOS, the `ant` CLI is available from Anthropic's Homebrew tap, `anthropics/tap`. Use the full name that includes the tap:

```bash
brew install anthropics/tap/ant
```

Once Homebrew finishes, confirm that the tool is installed:

```bash
ant --version
```

`ant` is the command-line tool that gives your terminal access to the Claude API, with each API resource exposed as a subcommand. The next step after installing is authentication, which `ant auth login` handles through a browser-based OAuth flow against the Claude Console.